**Guarding a scripted run against an unfamiliar repository's hooks**

To automate Claude Code over code written by others without being surprised by its hooks, act before the script starts, since a non-interactive `claude -p` run executes settings-file hooks with no trust dialog. Reading the settings files under the repository's `.claude/` directory shows what would run. Launching with the `--bare` flag is a second option. The third switches hooks off for that single run by passing the `disableAllHooks` setting on the command line:

```bash
--settings '{"disableAllHooks": true}'
```